Developers who keep a Claude Managed Agents agent (beta) in a file for `ant apply`, instead of creating it through SDK code, can still configure multiagent behavior. The settings sit in the file's YAML frontmatter, under the key `multiagent`, with the same contents an SDK request would carry. For example, the Python argument below has a direct frontmatter equivalent that turns on dynamic workflows (agent-written workflows that run other agents):

```python
multiagent={"type": "multiagent_20261001", "workflows": {"type": "enabled"}}
```

```yaml
multiagent:
  type: multiagent_20261001
  workflows:
    type: enabled
```